**I'm designing a table for Claude Academy enrollment data. What fields does each record from the API have?**

Every Academy Enrollment in the `data` array of `GET /v1/organizations/academy/enrollments` has nine fields:

- `id`: the enrollment's ID
- `type`: always `"academy_enrollment"`
- `actor`: an object identifying the member
- `course_id` and `course_title`: the course, with a title that can be null
- `status`: an object saying how far the member got
- `badge_issued_at`: when the course badge was issued, or null
- `created_at`: when the member first enrolled
- `updated_at`: the most recent of when Claude Academy recorded the enrollment, the last `status` or `badge_issued_at` change, and when the member moved it to this organization

Access requires a Claude Enterprise organization without HIPAA readiness enabled and an Admin API key with `read:academy`. Claude Platform (Claude Console) organizations are excluded.